Error handling that watches only for 403 on vault requests from a `limited` Claude Managed Agents cloud sandbox would miss one restriction, because it arrives as a 400. Its message opens with `Requests sent from a sandbox with restricted network access are not allowed to validate a credential.`, and the remedy is to issue the request from outside the sandbox. The request that triggers it is the validation of an `mcp_oauth` vault credential. Managed Agents is in beta and uses the header `managed-agents-2026-04-01`.